Marta maintains a support bot built on the Claude Agent SDK for Python, and she keeps its conversation transcripts in Postgres. One afternoon she reads a saved entry back and notices that its fields come out in a different order from the one they were written in. She wonders whether something is corrupting the data.

The cause is the column type. `PostgresSessionStore`, the SDK's reference implementation of the `SessionStore` interface for Postgres, writes one row per transcript entry into a column declared `entry jsonb NOT NULL`. Postgres `jsonb` reorders object keys on read-back: shorter keys come first, and ties are settled by byte order. The `SessionStore` contract permits this reordering, so Marta's entries are still valid. The adapter is reference code to copy into a project, and it is not packaged or maintained as production code.